**Q: How does Harmonic pitch itself on the Claude marketplace?**

Harmonic's listing on claude.com describes it as "an AI-powered research agent built into your workflow." The same sentence makes three claims about the benefit to users: "Discover startups earlier, research them faster, and act with confidence." These are the listing's own claims about the product, and it attaches no measurements to "earlier" or "faster." The concrete capabilities it names alongside them are searching, enriching and researching companies with Harmonic's proprietary data, finding companies through natural language, managing lists of companies and people, and accessing a team's network mapping and saved searches.